The `inline-tools-2026-09-15` beta gives the Claude API an append-only way to change a same-name tool's description or schema mid-conversation: a `tool_addition` carries the new definition. This matters on models with preserved thinking, such as Claude Fable 5.1, where rebuilding a tool definition invalidates `thinking` blocks produced under the old one. Outside the beta no such form exists. The developer either keeps the first-sent bytes for the life of the conversation and accepts the stale definition, or offers the changed text under a new tool name.